**Tines 3B and its Claude connector**

Tines 3B is described in its Claude marketplace listing as an AI-native platform for building agents, apps, and automations. The listing offers a connector, an integration that gives Claude a set of tools for acting inside 3B. With the connector added, a user can create, test, and ship apps, agents, and automations on Tines 3B without leaving Claude.

The connector works directly in the user's 3B tenant. Claude builds workflows there, runs them, ships them, and manages the workspace around them, and the user directs all of this through a conversation.

Two rules shape what Claude can do in the tenant.

The first concerns identity. Each user signs in with their own 3B account over OAuth, an authorization protocol. Claude then acts with that person's permissions, across the spaces that the person can access. Its reach in 3B therefore follows the account that signed in.

The second concerns confirmation. The connector treats reading differently from changing. Tools that are read-only can run without a confirmation for each call. Actions that change or delete data are flagged so that Claude asks the user first.

These rules answer separate questions. The OAuth sign-in settles whose permissions apply and which spaces are in scope, while the flagging of actions settles when Claude stops to ask before proceeding.